**Q: An engineer moved between RBAC groups mid-month. When I filter the Claude Enterprise cost report by group, does today's membership decide where her earlier spend lands?**

No, membership is judged on the day of the usage. With the `rbac_group_ids[]` filter of `GET /v1/organizations/analytics/cost_report` (legacy, Claude Enterprise plan, `read:analytics` scope), a row matches when the user belonged to any of the listed RBAC (role-based access control) groups on the UTC day the usage occurred. Her usage from days when she belonged only to the old group matches a filter on the old group, not the new one.

You can identify groups by tagged RBAC group ID (`rbac_group_...`) or by bare group UUID. Usage with no group attribution never matches this filter.